# One conversation, two organizations: what each Inference hooks server sees

Consider two Claude Enterprise organizations, both with Inference hooks on. Each runs an AI security server, an HTTPS service that gets a signed `POST` from Anthropic carrying the transcript of each governed request and answers allow or deny. Organization A has **Check files** and **Validate tool calls** enabled. Organization B has both disabled. In each, a user supplies a file of a kind that file checks cover, asks a question about it, and gets a model response that contains tool calls.

| Moment | Organization A | Organization B |
| --- | --- | --- |
| Before the file is stored | File frame | Nothing |
| Before inference starts | Prompt frame | Prompt frame |
| Before any tool call in the response runs | Tool call frame | Nothing |

Wherever a frame is sent, Anthropic waits for the server's response, and the wait ends when it arrives or when the verdict timeout elapses. The file frame is delivered to A's server in the same way as the other requests.

The prompt frame is sent once per governed inference request. Its `messages` array holds the conversation up to the current model call, with each entry made of a `role` and an array of typed `content` blocks. A user message can carry the question as a `text` block and a document as an `attachment` block:

```json
{
  "type": "attachment",
  "file_name": "q2-report.txt",
  "media_type": "text/plain",
  "size_bytes": null,
  "text": "Q2 revenue grew 14% quarter over quarter..."
}
```

Code shared between these organizations must not wait for a file frame before judging a prompt, or expect a tool call frame to follow one. An organization can receive some frame kinds and not others, and B's server receives neither of those two.